An unfinished plan check can block adding a claude.ai connector (a remote MCP server on your account) from Claude Code, so a second try may work. Verify beforehand that you run v2.1.330 or later for Pro, Max, or Ultra, or v2.1.332 or later for Team or Enterprise. When retrying changes nothing, use `--transport http` to keep the server in your Claude Code configuration. Team and Enterprise members may alternatively connect it at claude.ai/customize/connectors or, if it is missing there, have an Owner add it under Organization settings > Connectors. This advice answers `--web isn't available yet` from `claude mcp add --web`.